During a review, a security engineer asks what stops a stranger on the internet from talking to the company's Claude apps gateway if a firewall rule is ever wrong. With the default configuration, nothing in the gateway does. When both `access_control` lists are empty, it serves any client address and only the network restricts who reaches it. The exposure matters because a gateway can push managed settings that run commands on developer machines.

To refuse clients from outside, she sets `access_control.allow_cidrs` in `gateway.yaml` to the private ranges:

* IPv4: `10.0.0.0/8`, `172.16.0.0/12`, `192.168.0.0/16`, `100.64.0.0/10`, and `127.0.0.0/8`
* IPv6: `::1/128` and `fc00::/7`

She also adds any other internal ranges that developers connect from, because a non-empty `allow_cidrs` makes the gateway default-deny. A relay missing from `listen.trusted_proxies` can still hide public traffic behind its private address, so the gateway must stay unreachable from the public internet as well.